**Getting a contract out of email for review**

A contract that a small business needs reviewed may be sitting as an attachment in a recent email. Anthropic's Small Business plugin handles this case by directing Claude to look for such attachments through the Gmail MCP connector. The instructions come from a reference file inside the plugin's contract-review skill, published in the GitHub repository anthropics/knowledge-work-plugins. That file is named `gmail-fetch.md`, and its heading reads "Gmail: finding contract attachments".